**Q: I'm new to this, so bear with me. If GitHub or my database already exists and works fine, what is the MCP Server doing in between?**

It acts as an interface to that service. In Model Context Protocol (MCP), each MCP Server is a wrapper around an outside service, such as GitHub, AWS, or a database. The wrapper provides pre-built tools that you can use immediately, so Claude gains a way to work with the service without you building those tools first. The service itself stays outside. A GitHub MCP Server, for example, holds a tool like `get_repos`, and that tool calls GitHub. Your own server connects to the MCP Server as an MCP Client.